# How to cap and track spending on Code Review for Claude Code

Code Review for Claude Code, the GitHub pull request reviewer for Team and Enterprise plans (not available with zero data retention enabled), has its own billing. Usage is charged separately through usage credits and doesn't count against the plan's included usage. Organizations that run other Claude Code features through AWS Bedrock or Google Vertex AI still see Code Review costs on their Anthropic bill.

## 1. Set a monthly spend cap

Go to Organization settings > Usage at https://claude.ai/admin-settings/usage. Configure the limit for the service named Claude Code Review.

## 2. Watch the two cost views

Spending is visible in two places. The analytics dashboard has a weekly cost chart, and admin settings has a column with the average cost per review for each repository. Use the chart for the week-to-week trend and the column to compare repositories.

## 3. Read the rest of the dashboard

The Code Review analytics dashboard at https://claude.ai/analytics/code-review reports activity across the organization in four views:

- **PRs reviewed** gives a daily count of pull requests reviewed over the time range you select.
- **Cost weekly** shows what was spent on Code Review each week.
- **Feedback** counts review comments that were auto-resolved because someone addressed the issue.
- **Repository breakdown** lists, for each repository, how many PRs were reviewed and how many comments were resolved.